**My code rewrites old turns. Is the cache the only concern?**

*I inherited a Claude API integration that tidies earlier messages before resending them. I accept that it hurts prompt caching. Anything else I should know?*

Yes, there is a second issue: preserved thinking. Under preserved thinking, the Claude API checks certain edits to conversation history, so code that alters history already sent may need migrating to it.

Start by listing every place where the integration modifies past content. Then compare that list with the current Preserved Thinking documentation, which states which edits the API checks; don't assume that your tidying is exempt. Moving toward append-only history, where new content is added at the end and earlier messages stay untouched, also removes the edits that can restart the prompt cache.